**Detecting a reviewer that started over**

An unattended review agent that is supposed to resume its earlier session might begin from nothing, and the operator needs a way to notice. The Claude Cookbook scheduled repository reviewer, using the Python Claude Agent SDK, makes the follow-up reply state which review id and finding ids it inherited. Values matching the first run mean the earlier review came along, while a restart is visible in the same values and surfaces in that run's log line. The two fields involved are `previous_review_id` and `previous_finding_ids`.